**`anthropic.session.id`**

`anthropic.session.id` is a string attribute on OpenTelemetry spans in Claude Managed Agents, and its value is the session ID. It's one of the IDs used to group a session's spans when they fall in different traces. Not every span related to sessions has it. Spans for methods that don't act on one session leave it out, and `anthropic.sessions.list` is an example of such a span.